Telling an incoming Claude model to follow different rules than its predecessor shouldn't involve rewriting the top-level prompt, since that can invalidate earlier thinking blocks on the Claude API. If the handoff falls inside a tool loop, label each model's instructions and keep them all in the shared `system` prompt, because Claude Sonnet 5.5 can ignore appended messages at that point. Otherwise, word the new rules as replacing the last model's and add them at the end of the history. That addition, also used for other mid-conversation changes, is an appended `role: "system"` message.